Before letting his team use an automated screen on new brand names, a general counsel asks to see the steps it follows from start to finish.

The `clearance` skill in the `ip-legal` plugin of Anthropic's anthropics/claude-for-legal repository sets out this order:

1. Read the practice profile.
2. Run intake: mark, goods or services, classes, jurisdictions, and visual form or stylization.
3. Run a knockout check for intrinsic bars, such as a generic or descriptive term.
4. Search for similar marks.
5. Walk the likelihood-of-confusion factors, flagging each one.
6. Write a triage memo carrying the work-product header that fits the user's role.
7. Close with recommended next steps, adding a non-lawyer gate when the user's role is non-lawyer.

The memo goes to the matter folder if a matter is active, and otherwise to the practice outputs folder. It never concludes that the mark is clear.